**Q: My read is that Anthropic would still steer most companies toward hosted Claude Code over self-hosting. Correct?**

Correct. In its August 6, 2026 announcement of self-hosted environments, which run Claude Code sessions on an organization's own infrastructure, Anthropic wrote: "For most enterprises, we strongly recommend our hosted offering for operational simplicity with no infrastructure to run or maintain." Anthropic positions self-hosted environments for teams whose network, tooling or compliance requirements call for keeping agent execution on infrastructure they control. It adds a warning for those teams: they should plan to staff engineering to own both the setup and the ongoing maintenance.